**Q: Someone moved out of our engineering RBAC group mid-month. If I filter the Claude Enterprise per-user cost report to that group, I assume it goes by current membership and drops them entirely?**

No, matching goes by the day of use. With the `rbac_group_ids[]` filter on the legacy `GET /v1/organizations/analytics/user_cost_report` endpoint, a row matches when the user belonged to any of the listed groups on the UTC day the usage occurred. Their usage from days in the group still matches, and later usage does not unless they were in another listed group. Usage with no group attribution never matches.

The filter takes up to 100 values, either tagged RBAC group IDs (`rbac_group_...`) or bare group UUIDs. Calls need a Claude Enterprise plan and a `read:analytics` key.